A solutions engineer named Hana has a folder for her new recruiting exercise and the sample data to go with it. She now wants to decide what the agent can reach and how it behaves when attendees first run it, and she was about to start editing the shared runner to do so.

In anthropics/agent-sdk-workshop, the hands-on materials for the Python Claude Agent SDK, those choices belong in the breakout's own `config.py`. A breakout is an exercise where attendees assemble pre-built parts into an agent. Hana fills in starting values for three names:

- `TOOL_CATEGORIES`, the categories of pre-built tools
- `SUBAGENTS`, the pre-built sub-agents
- `SYSTEM_PROMPT`, the prompt

The shared code in `02-breakouts/_shared/agent_base.py` takes any config module, validates it and translates categories to tool names. Her values are a starting point, since attendees pick from lists and write prompts without writing code.